The renewal-tracker skill belongs to the commercial-legal plugin in Anthropic's claude-for-legal GitHub repository. It maintains a register of contract renewals, shows which contracts have cancel-by deadlines coming up, and warns before notice windows close. Its description lists the requests it is meant for, including "what's renewing soon", "what renewals are due", "did we miss a cancellation window" and "add this to the renewal tracker". It can also run on a scheduled basis, and it receives handoffs from the saas-msa-review skill.